**New instructions halfway through a cached conversation**

Imagine a tutoring app on the Claude API that must switch to shorter answers after forty turns. Rewriting the top-level system prompt would throw away the system and messages caches. The instruction can go at the end of the history instead, as a mid-conversation system message:

```json
{"role": "system", "content": "Keep answers to two sentences."}
```

The earlier prefix remains a cache hit. This works without any beta header on Claude Haiku 5.5, Sonnet 5.5 and 5.6, Opus 4.8, 5, 5.5 and 5.6, Fable 5, 5.1 and 5.2, and Mythos 5, 5.1 and 5.2.